Prompt cache lifetime on the Claude API includes generation time. The clock runs from the start of the request that writes or reads the cache entry, and the end of the response does not reset it. On the default 5-minute cache, a response that takes 4 minutes to stream leaves roughly 1 minute: a follow-up request reusing the same cached prefix must start within about that long after the response completes.